Mid-conversation system messages and per-message effort are two append-only forms on the Claude API for changing behavior partway through a conversation. A mid-conversation system message takes the place of rewriting the `system` field. Per-message effort takes the place of changing the top-level effort setting. Both are meant to be used instead of the direct changes, because rewriting `system` or altering a top-level setting can restart the prompt cache that keeps time to first token low.